While reading Zoom's documentation for Mac developers, a junior engineer named Lucía found an advanced feature described in two places, once near the top of the docs and once deeper inside another folder. She wondered whether these were two different interfaces and whether she had to choose between them.

The partner-built Zoom plugin for Claude, in Anthropic's knowledge-work-plugins GitHub repository, addresses this in its macOS Meeting SDK versioning reference, under "Contradiction/Drift Notes". According to that reference, the SDK docs contain both top-level and nested advanced-feature paths. Its advice is to "treat them as parallel documentation organization, not separate APIs."

Lucía therefore has no choice of API to make. She can read both paths as two arrangements of the documentation for the same advanced feature, and build one integration.